Nightly jobs at a crossword publisher sent hundreds of clue-writing requests to the Claude API in July 2024, and the developer had throttled them with a sleep interval picked by guesswork. He did not know what ceiling he was trying to stay under.

The answer was in the Developer Console. Its June 27, 2024 update added three tabs: Usage, Cost, and Rate Limits. The Rate Limits tab, at console.anthropic.com/settings/limits, showed a developer's current API rate limits, so he could pace the nightly job against real numbers. The other two tabs, Usage and Cost, showed API usage and billing.

The limits themselves later changed shape. On November 20, 2024, the Messages API's tokens per minute rate limit was replaced with new input and output tokens per minute rate limits.